A value supplied by a user or a server can be ignored by Claude Desktop on 3P (third-party deployments) when the device's MDM (device management) profile contains nothing but app-behavior keys and that value could undo an update-control key. The fix is to put the values you rely on into MDM. Update keys protected this way include `disableAutoUpdates`, `installedUpdateEnforcementHours`, `autoUpdaterEnforcementHours` and `autoUpdaterIdleRestartHours`.